**Tineo is phone-only, right?**

No. The Tineo app, from the travel-planning service listed as a plugin in the Claude marketplace, is available on five platforms: iOS, Android, MacOS, Windows and the web. That covers both major phone systems, two desktop systems and a browser version. A group in which one friend carries an iPhone, another uses Android and a third prefers planning on a Windows laptop can each find a version for their device. More information is on Tineo's website, https://tineo.ai.